Risk detection in self-hosted Claude Managed Agents has Claude review agent sessions for risky behavior, and it can be used alongside other controls. Permission policies decide each tool call before it runs. Credential vaults keep credentials out of the agent's prompt and sandbox. The egress gateway limits the hosts that sandboxes can reach. Each of the three can be combined with risk detection.